**Can my students see the prerequisite map Claude made for my syllabus?**

*The dependency graph Claude drew while I was planning turned out really clear, and I think my class would get a lot from seeing how the topics connect. Is there a way to pass it along?*

Ask Claude to turn the dependency view into an artifact, a version of the map you can then share with students. The same graph that helped you plan the order serves them as a study map of which topics build on which. One condition applies: whether you can share the artifact, and how, depends on your Claude plan, so confirm what your plan allows before promising it to the class.